To have the Claude Office add-in call a Foundry resource directly without a key, the token is audienced to Azure's `https://cognitiveservices.azure.com` and not to the customer's app. That is why the admin skips Expose an API and leaves `accessTokenAcceptedVersion` alone. What the claude-for-msft-365-install plugin asks for is the delegated `user_impersonation` permission from Azure Cognitive Services, the Cognitive Services User role for every user via the resource's Access control (IAM) page, and `entra_scope=https://cognitiveservices.azure.com/.default` in the manifest. This configuration applies when the manifest combines `gateway_auth_source=entra` with `azure_resource_name`.